**We'd rather hire outside help to set Claude up for our small company than do it ourselves. Has Anthropic named any consultants who focus on businesses our size?**

Yes. With its fall release of Claude for Small Business, Anthropic said it had begun identifying consulting partners and system integrators focused on small and medium businesses (SMBs) within its Claude Partner Network. The first group it named had eleven firms: A.team, AnswerRocket, Bold Tech, Caylent, First Line Software, Grid Dynamics, LightCI, Loka, Praecipio, Rosetree Solutions, and The Agile Monkeys. Anthropic described this as a beginning and said it planned to add more partners to the list.